A chess-annotation tool built on Claude Mythos Preview offers three modes in its settings: let the model decide, give it a fixed reasoning allowance, or skip reasoning. Testers report that the third mode always fails.

Claude Mythos Preview cannot have thinking turned off. A Claude Messages API request with `thinking` type `"disabled"` returns a 400 error on this model, so that mode has to go.

The other two modes are valid. With no `thinking` field, or with type `"adaptive"`, Mythos Preview uses adaptive thinking and determines whether and how much to think. It also accepts type `"enabled"`, which is extended thinking against a required `budget_tokens` value. Extended thinking is deprecated, though, and where a model takes both types, adaptive is the one to use:

```json
"thinking": {"type": "adaptive"}
```